Three times in a row, an engineer at a freight-insurance broker gets the identical fingerprint while auditing the deployments that connect Claude to the firm's quoting server. He has been rerunning one command from the same terminal without changing its target.

In a Claude Enterprise MCP tunnel check, the fingerprint of the certificate authority (CA) is printed once per install, meaning per deployment of the tunnel stack, and each run is aimed at that install alone. How to aim it depends on the deployment method:

- **Helm:** use that install's own name and its own cluster context.
- **Docker Compose:** use that install's own deployment directory.

He repeats this for every install of the tunnel, including stopped ones and those that share a cluster or host, before the list goes to the Owner for comparison with **Certificates**.